**Decision guide: choosing a Claude Code hook event by what you want to control**

Claude Code hook events differ in when they run and in whether they have decision control, meaning the power to affect whether an action goes ahead.

| Goal | Event | Can it stop the action? |
| :- | :- | :- |
| Check a tool call before it is processed | PreToolUse | Yes |
| Log or block shell commands run while a skill loads | PreSkillShellCommand | Yes |
| React when a specific file changes on disk | FileChanged | No |
| Change how assistant text looks on screen | MessageDisplay | No |

**Pick PreToolUse to gate what Claude does with a tool.** It fires once Claude has created the tool parameters and before the call is processed, and it can allow, deny, ask or defer.

**Add PreSkillShellCommand when skills run shell commands.** These injected commands pass a permission check and execute during skill loading. PreToolUse doesn't fire for them.

**Pick FileChanged when the file matters more than the writer.** Matching file-editing tools by name in PreToolUse is the wrong approach for noticing every change to a file, and FileChanged responds whatever wrote it. The trade-off is timing. FileChanged runs after the change and has no decision control, so it can't prevent the write.

**Pick MessageDisplay for appearance only.** It can swap the displayed text through `displayContent`, but it can't block a message or alter the transcript or what is sent to Claude. Its `systemMessage` and `continue` outputs are discarded.